The scope of Claude's prompt cache is defined by two facts that matter in cost work. First, the cache is per-model. Second, on the Messages API the top-level effort shapes the rendered prompt. Together they explain how choosing a model or an effort level can break caching. A check made only at setup is therefore insufficient. Cache health is verified again after every model or effort decision, including each step of a model × effort walk, the search across combinations of model and effort.